A volunteer maintaining a community radio station's website wants a Claude agent to work with the GitHub repository where the site's pages are kept. He knows the address of GitHub's tool server but cannot tell where it goes in his Go code.

With Claude Managed Agents, in the Go SDK's `client.Beta` namespace, that address is declared on the agent as an MCP server, a remote source of tools. `anthropic.BetaAgentNewParams` has an `MCPServers` field, a slice of `anthropic.BetaManagedAgentsURLMCPServerParams`, and each entry gives a `Name` and a `URL`:

```go
agent, err := client.Beta.Agents.New(ctx, anthropic.BetaAgentNewParams{
    Name:  "Station Site Helper",
    Model: anthropic.BetaManagedAgentsModelConfigParams{ID: "claude-opus-5-6"},
    MCPServers: []anthropic.BetaManagedAgentsURLMCPServerParams{{
        Name: "github",
        URL:  "https://api.githubcopilot.com/mcp/",
    }},
    Tools: []anthropic.BetaAgentNewParamsToolUnion{
        {OfMCPToolset: &anthropic.BetaManagedAgentsMCPToolsetParams{MCPServerName: "github"}},
    },
})
```

No credentials appear in the entry. They are stored in a vault, which a session attaches through `VaultIDs`.